`write:project_tags` lets an Enterprise Admin API key add values to a tag's list and set or remove the tags on each project. `read:project_tags` shows the organization's tags, the values listed for each tag, and the tags that each project carries. Their reach covers projects throughout the Claude Enterprise organization and doesn't stop at private projects. The Admin API for project tags, which these two scopes serve, is in beta.